Omar, an equity research associate, needs three years of quarterly figures for Microsoft and is unsure how to phrase the request so that Claude fetches the right series from the right place.

With the Daloopa integration enabled in Claude, he names the integration, the metrics and the period in his prompt:

```
Using Daloopa, retrieve Microsoft's revenue, operating margins, and free cash flow for the last 12 quarters. Also pull segment revenue breakdowns for the same period.
```

Daloopa provides SEC filings and fundamentals. This retrieval gives Omar the core metrics for assessing operational performance and cash generation, and the segment data reveals which business units drive growth and profitability. Using Daloopa's data may require a separate subscription or API key from that provider.